**Q: New to workflow YAML here. Where do I tell the Claude Code GitHub Action that I want Bedrock rather than the Claude API? And what would it be for Google or Microsoft?**

You add one input to the `with:` block of the `anthropics/claude-code-action` step in your workflow file. For Amazon Bedrock it looks like this:

```yaml
with:
  use_bedrock: "true"
```

Google Cloud's Agent Platform uses `use_vertex: "true"`, and Microsoft Foundry uses `use_foundry: "true"`. Note that the Google input is named `use_vertex` even though the provider is called Agent Platform. Claude Code GitHub Actions calls the Claude API by default, so this input is what selects a cloud provider. The input alone isn't the whole setup: your cloud account must also be configured to trust the workflow's OpenID Connect (OIDC) token.